**Three retrieval techniques and the weaknesses they address**

Retrieval Augmented Generation (RAG) supplies Claude with chunks of a document collection when it answers, so answer quality depends on finding the right chunks. The Claude Cookbook guide "Enhancing RAG with contextual retrieval" (September 13, 2024) tested three improvements on 248 queries over a dataset of 9 codebases. Its metric, Pass@k, checks whether the correct ("golden") chunk is among the first k results.

Each technique targets a different failure. Contextual embeddings solve the "isolated chunk" problem by adding context to a chunk before it is embedded. Hybrid search with contextual BM25 catches keyword-specific queries that embeddings miss. Reranking applies more sophisticated relevance scoring to refine the final selection.

The guide's summary table lists these results:

| Approach | Pass@5 | Pass@10 | Pass@20 |
|---|---|---|---|
| Baseline RAG | 80.92% | 87.15% | 90.06% |
| + Contextual Embeddings | 88.12% | 92.34% | 94.29% |
| + Hybrid Search (BM25) | 86.43% | 93.21% | 94.99% |
| + Reranking | 92.15% | 95.26% | 97.45% |

The step from the first row to the second was the largest single improvement, which the guide puts at about 5-7 percentage points. In the table, hybrid search edges past contextual embeddings at k=10 and k=20 but sits below them at k=5.

The last row is the best at every k. It comes from contextual embeddings combined with Cohere's `rerank-english-v3.0` model; the reranker was not applied to the hybrid pipeline. At k=10, the share of failed retrievals fell from 12.85% for baseline RAG to 4.74% with reranking.